Hannah, a data analyst with a sore wrist, speaks her prompts to Claude Code in VS Code. Sometimes she pauses to study a chart and then finds that the microphone is no longer listening. She worries that her half-finished prompt has been thrown away.

Voice dictation in the Claude Code VS Code extension stops by itself in two cases: after 15 seconds without recognized speech, and on reaching the 2-minute limit. Version 2.1.307 (October 21, 2026) added a notice on the microphone button for those automatic stops. It says why dictation ended and confirms that the text so far is kept. Hannah's long look at the chart matches the 15-second case, and an uninterrupted ramble would hit the 2-minute one. On 2.1.307 or later, a glance at the microphone button tells her which happened.